# Questions and answers: old SSH encryption methods in Claude Desktop

**Desktop warns that Claude may stop connecting to my host. Why?**
The SSH server or your key needs a different encryption method. The same holds for `Incompatible SSH server`, `Ask <host>’s admin to update its SSH server`, `DSA keys not supported` and `Add a newer SSH key on <host>`. Select **Details** in the warning or **View details** in the error, make the matching change, then quit and reopen Desktop.

**Which cases are fixed on the server?**
For `SSH key exchange` or `no matching key exchange`, add a key exchange method to the server. For `no matching` followed by `host key`, `cipher` or `MAC`, ask the server's administrator to update its SSH server.

**`ssh-add -l` lists my DSA key. How do I add an ECDSA key?**
Keep the DSA key in place. Run `ssh-keygen -t ecdsa -b 384`, in PowerShell if you're on Windows, and accept the default file name. Answer `n` to an overwrite prompt and use the `id_ecdsa` key you already have. Then run `ssh-add` to load the key into the SSH agent.

**How does the key reach a server on a custom port?**
On each Linux or macOS server that you reach with the DSA key, `-p` goes before the **SSH host** value. This example uses host `devbox` and **SSH port** 2222, and a connection without a port value omits `-p`:

```powershell
cat ~/.ssh/id_ecdsa.pub | ssh -o PubkeyAcceptedKeyTypes=+ssh-dss -p 2222 devbox "(echo; cat) >> .ssh/authorized_keys"
```

On a Windows server, add the line in `id_ecdsa.pub` to the account's `authorized_keys` file instead.

**How do I confirm that it worked?**
Run `ssh -p 2222 devbox`. The key works if no account password is needed to sign in.